A dimmed **Share** button on a Claude Code session, showing "Sharing is disabled by your organization.", means the block sits at the organization level. Ask an organization Owner to open **Organization settings > Data and privacy**, at claude.ai/admin-settings/data-privacy-controls, and switch on the setting named **Share cloud sessions**. Some compliance configurations prevent session sharing regardless, so in those organizations sharing stays unavailable even after the Owner enables it.